**Can I just send my Google identity token to the Claude API as the credential, once Anthropic knows about Google?**

The Google token is the input to an exchange, and registering Google is only the first of three stages in Workload Identity Federation (WIF):

1. Register Google's issuer, `https://accounts.google.com`, with Anthropic.
2. Bind your Google service account to an Anthropic service account. A federation rule does this by matching claims in the token and naming the Anthropic service account as its target.
3. At run time, the workload fetches its Google-signed identity token and exchanges it at `POST /v1/oauth/token` for a short-lived Claude API access token.

The access token from stage three is what your code uses to call the Claude API. Workloads on Claude Models on Google Cloud (Anthropic managed) skip all of this and use Google Cloud credentials.